After installing the Zoom plugin from the anthropics/knowledge-work-plugins repository, a freelance contractor wonders how the guidance for custom mobile video gets called up. He knows the plugin has slash workflows such as `/start` and `/debug-zoom`, and he goes looking for how the React Native material is configured.

The header of the `zoom-video-sdk-react-native` skill answers him. The skill is marked as not user-invocable, and it lists trigger phrases:

```yaml
name: zoom-video-sdk-react-native
user-invocable: false
triggers:
  - react native video sdk
  - zoom react native video sdk
  - "@zoom/react-native-videosdk"
  - custom video react native
  - react native session join
  - zoom videosdk react native
```

Those six phrases describe the work the skill is for: custom video sessions in React Native with Zoom Video SDK. One of them is the package name itself, `@zoom/react-native-videosdk`.